**Oversized photo went through Claude with no complaint. Will any size work?**

No. By default, Claude shrinks an image that exceeds the model's resolution limits instead of refusing it, which explains your success. That holds only up to the Claude API's request limits, such as 8,000 px on the longest side. Past those limits, the request fails with a validation error.

You can also make resizing itself a failure. Set `transformations` on the image block in a Messages request, and an image that would be resized is rejected with a 400 `invalid_request_error`:

```json
{
  "type": "image",
  "source": { "type": "base64", "media_type": "image/png", "data": "..." },
  "transformations": { "oversized_image": "error" }
}
```

One more case skips automatic resizing: screenshots and zoom images returned in a `tool_result` to the computer use and browser use toolsets are rejected when they exceed the model's limits.